**Briefing for cloud security: who can reach an EFS bucket, and how long Sealed Safety Data stays**

Customer-owned storage, a beta feature within Enterprise Frontier Safeguards (EFS), places a workspace's Sealed Safety Data in a Google Cloud Storage bucket in your own project. This briefing covers access from outside, access from inside, and expiry.

*Access that must stay open.* Anthropic's accounts need to reach the bucket, and three controls have to be checked against that need:

- A VPC Service Controls perimeter requires an ingress rule for `storage.googleapis.com` that admits Anthropic's accounts. The rule has to admit them from any source.
- IP filtering can't extend to Anthropic's accounts.
- An IAM deny policy can't cover them either.

*Access that already exists.* Roles on the project carry into its buckets. A person with the Viewer role can download objects from every bucket in the project. This matters because the bucket can hold more than sealed data: Transcripts and Safety Case files aren't sealed, and anyone who downloads them can read their contents. People with the Editor or Owner role can do more, since they can also change or delete the objects. A proposal to serve several Anthropic organizations from one project should go ahead only if that access is acceptable.

*How long Sealed Safety Data stays.* Expiry is handled by the bucket's own lifecycle rules and happens in two stages for each object. Once the object is 28 days old, the rules delete it. At least a day later, they remove it permanently.